**Focused, testable search components**

Keeping each search implementation focused and testable, while still combining their strengths cleanly in the finished system, is the benefit of separating the indexes from the code that merges their results. Embedding-based semantic search stays in one class, BM25 lexical search stays in another, and a coordinator brings the two together. The Python RAG (retrieval-augmented generation) pipeline in Building with the Claude API on Claude Academy follows this modular approach, with `Retriever` as the coordinating class.